**Claude Code just showed a dialog saying my `~/.claude.json` is damaged. Do I have to rebuild the file by hand?**

Look at the dialog's options before you edit anything. Claude Code 2.1.361, released on January 6, 2027, added an option to restore a backup from the dialog that appears when `~/.claude.json` is damaged. That puts the recovery step in the same place as the warning: you pick the restore option there instead of starting with a manual repair of the file in your home directory. If the dialog on your machine offers no such choice, check your version with `claude --version`, because the option arrived in 2.1.361.